Dana manages litigation for a company with one case in a US court and another abroad. She has documents from discovery in both and asks whether limits on reusing them are only an English concern.

According to the chronology skill in the litigation-legal plugin (Anthropic's anthropics/claude-for-legal repository), they are not. England and Wales has the implied undertaking, which confines disclosed documents to the proceedings in which they were disclosed, subject to exceptions. In the US, the skill says, protective orders and Rule 26(c) may impose similar restrictions, and its instruction is: "Check the order." For other jurisdictions it says similar restrictions commonly apply, and directs: "Check the local rule."

For Dana, that means reading any protective order in the US case and looking up the local rule for the foreign one. If she cannot confirm the use is permitted, the skill flags it.